One to three minutes is the wait a participant should expect for every check and for every question asked of the SRE agent built on Claude Managed Agents. The stated reason is that the real agent is being run against the live API. The script responsible is `check.py`, part of the Ship Your First Managed Agent sample among Anthropic's Code with Claude workshop materials.